`bump-plugin-shas`, the action in anthropics/claude-plugins-community that updates stale external plugin SHAs, contains the per-bump companion to the `owner-liveness-sweep` action: it verifies each entry it is about to bump. The sweep has a wider scope. It covers the whole corpus, including every entry that is not being bumped, and therefore catches drift that a per-bump gate never sees.